**Q: Am I right that Zoom Video SDK Web can do the basics without the SharedArrayBuffer headers now?**

Yes, as of v1.11.2. The Zoom plugin's "Known Limitations & Quirks" reference, part of a partner-built plugin in Anthropic's knowledge-work-plugins repository, says that as of that version the SharedArrayBuffer setup is elective for basic functionality.

Elective for the basics does not mean unnecessary everywhere. The same reference says that some Video SDK Web features require the SharedArrayBuffer headers, which are these two:

```
Cross-Origin-Opener-Policy: same-origin
Cross-Origin-Embedder-Policy: require-corp
```

So an app on v1.11.2 that sticks to basic functionality can leave them out, while an app that uses one of the features that depend on SharedArrayBuffer still has to send both.